The daemon directory of `mcpdod`, the background connection daemon behind the `mcpdo` command in MCP Inspector v2, has mode `0700`. Each of the four files that the daemon writes there (`mcpdod.sock`, `mcpdod.lock`, `mcpdod.token` and `mcpdod.log`) has mode `0600`. On Unix the directory is created with that mode, or tightened to it if it already exists; it is owned by you and must be a real directory, not a symlink. Root and any process running as your user can still reach the socket.